**Troubleshooting: the collector went quiet after a Claude Code upgrade**

**Symptom.** A scheduled job runs Claude Code non-interactively with `-p`, or through an Agent SDK session. After an upgrade to v2.1.282 or later, the OpenTelemetry collector stops receiving data, and the job printed no notice about it.

**Why it worked before.** The repository's `.claude/settings.json` held the exporter configuration in its `env` block. Project and local `env` values normally wait until you trust the workspace, but `-p` mode skips the trust dialog and applies them at startup, so the job picked them up.

**Cause.** From v2.1.282, project and local settings can't choose where telemetry goes. Claude Code ignores these variables in those two files:

- The exporter selectors `OTEL_LOGS_EXPORTER`, `OTEL_METRICS_EXPORTER`, and `OTEL_TRACES_EXPORTER`, unless the value is `none`
- `OTEL_EXPORTER_OTLP_*` variables whose names end in `_ENDPOINT`, `_HEADERS`, `_PROTOCOL`, `_CERTIFICATE`, `_CLIENT_KEY`, or `_INSECURE`, both generic (`OTEL_EXPORTER_OTLP_ENDPOINT`) and per-signal (`OTEL_EXPORTER_OTLP_METRICS_HEADERS`)
- `OTEL_EXPORTER_PROMETHEUS_HOST` and `OTEL_EXPORTER_PROMETHEUS_PORT`

A `-p` run or an Agent SDK session shows no notice when this happens, which is why the collector needs a check after the upgrade.

**Fix.** Move the variables to one of four places: user settings, managed settings, the job's environment, or a file passed with `--settings`. This example moves the endpoint into a separate file for the `--settings` flag:

```json ci-settings.json
{
  "env": {
    "OTEL_EXPORTER_OTLP_ENDPOINT": "https://collector.example.com"
  }
}
```

Move the other ignored telemetry variables with it, including `CLAUDE_CODE_ENABLE_TELEMETRY`, then confirm that data reaches the collector again.